**Q: Length limit on review replies in the Small Business plugin's review-reputation skill?**

Under 60 words. Anthropic's review-reputation skill sets that ceiling for the review responses Claude drafts, and its response-patterns reference gives the reason in one line: "A long reply reads as arguing, whatever it says." The concern is the impression that length creates, separate from the content. By that reasoning, even a polite and accurate reply looks like a dispute once it runs long. If an owner of a repair shop has three paragraphs to say about a one-star complaint, the skill's draft would still stay under 60 words.